**Code review: `RepResult` output from a custom hillclimb adapter**

An adapter converts a run directory into hillclimb `state.json` (schema v2). A `RepResult` records one repetition of an example for one variant. This excerpt came up for review:

```json
"results": {
  "v1": [
    { "rep": 1, "status": "ok", "scores": { "clarity": 8 },
      "explanation": "Well organized." },
    { "rep": 2, "status": "truncated", "scores": { "clarity": 0 } }
  ]
}
```

**Numbering.** `rep` counts from 0, so these should be 0 and 1. Since the default is the array index, the field can be dropped here.

**Status.** The `status` field appears only when a rep is not 'ok', so remove it from the first entry. The second entry is right to say `truncated`, but its `scores` must then be `{}`.

**Explanation.** Judge rationales are keyed by metric id. A bare string has the wrong shape.

**Optional additions.** `model` holds the id of the model that produced the rep, read from the response. `perf` maps perf field ids to numbers, `attachment` is a relative path to an output screenshot, and `transcript` is a `Turn[]` list. Only `scores` lacks an optional marker.

The corrected version:

```json
"results": {
  "v1": [
    { "scores": { "clarity": 8 },
      "explanation": { "clarity": "Well organized." },
      "perf": { "latency_s": 4.2, "tool_calls": 2 },
      "attachment": "shots/case-7-rep0.png" },
    { "status": "truncated", "scores": {} }
  ]
}
```

The enclosing `Example` still needs its string `id` and `prompt`, which are required along with `results`. Its `split`, `tags`, `meta` and `attachments` fields are optional.